**Q: Bad task ID or bad pagination cursor sent to my MCP server: which error code?**

Use `-32602` (Invalid params) for both. The Model Context Protocol's Tasks proposal, SEP-1686 (created 2025-10-20), says the receiver, meaning the side that runs the task, MUST return this JSON-RPC error for an invalid or nonexistent `taskId` in `tasks/get`, `tasks/list` or `tasks/result`. An invalid or nonexistent cursor in `tasks/list` requires the same code. A missing task looks like this:

```json
{
  "jsonrpc": "2.0",
  "id": 70,
  "error": {
    "code": -32602,
    "message": "Failed to retrieve task: Task not found"
  }
}
```

These rules belong to the experimental tasks design recorded for the `2025-11-25` specification. The draft specification moves tasks into the `io.modelcontextprotocol/tasks` extension (SEP-2663).